Two files named CLAUDE.md matter when the Regulatory Counsel Plugin (anthropics/claude-for-legal) is set up. One is a template, `${CLAUDE_PLUGIN_ROOT}/CLAUDE.md`, which serves as the scaffold for the profile's sections. The other is the finished practice profile, written to `~/.claude/plugins/config/claude-for-legal/regulatory-legal/CLAUDE.md`, with any missing parent directories created along the way. Turning the first into the second is the job of the `cold-start-interview` skill in the `regulatory-legal` plugin.